**Q: Can someone show me a complete `resources/list` call for MCP 2026-07-28? I can't work out where the protocol version and client details are supposed to go.**

They sit inside `params._meta`, under keys prefixed with `io.modelcontextprotocol/`. This example request for the Model Context Protocol 2026-07-28 schema carries the protocol version, the client info and the client capabilities:

```json
{
  "jsonrpc": "2.0",
  "id": "list-resources-example",
  "method": "resources/list",
  "params": {
    "_meta": {
      "io.modelcontextprotocol/protocolVersion": "2026-07-28",
      "io.modelcontextprotocol/clientInfo": {
        "name": "ExampleClient",
        "version": "1.0.0"
      },
      "io.modelcontextprotocol/clientCapabilities": {}
    }
  }
}
```

The client identifies itself with a `name` and `version` under `clientInfo`, and in this example its capabilities are an empty object. The method `resources/list` asks the server for the resources it has.